Yuki, a site reliability engineer, usually learns that Plugins have stopped updating from the team's Git repository only when a colleague complains. She wants an alert.

List Plugin Marketplaces in the Claude API, `GET /v1/organizations/plugin_marketplaces`, gives her a field to watch. Each plugin marketplace, the place where Plugins live, has a `sync_status` holding the outcome of its most recent synchronization: `success`, `in_progress`, `failed_content`, `failed_transient`, `failed_auth` or `failed_limits`. Her job can alert on the four failure values. A value the API does not yet name is returned as stored, so unknown strings need handling too.

Null is not a failure. The field stays null until a synchronization is first attempted, which means it is always null for a `manual` marketplace, one whose Plugins are uploaded. The Plugins API is available to Claude Enterprise organizations only, and not to those with HIPAA readiness enabled.